Marcus likes a minimal setup. Reviewing his plugin list in Claude Code, he sees entries that match nothing he downloaded, and he starts hunting for the catalog they came from so he can remove it.

No marketplace is involved. A plugin whose id ends in `@builtin` is built into Claude Code itself. Plugin ids take the form `<name>@<origin>`, and `claude plugin list --json` displays them, so Marcus can identify these entries by their suffix.

To manage one, he opens the `/plugin` panel in a session and enables or disables it there. He should expect a limit, though: some built-in plugins can't be turned off, and the built-in guard is one example. If such a plugin stays on, that is how Claude Code is designed to behave, not a mistake in his configuration.